"Our key is in one cloud, so we follow that cloud's steps, right?" asked a new hire on a board-game rules assistant, whose ticket was to have a Claude workspace use the team's own encryption key.

The key's location doesn't decide the procedure. With the Anthropic Terraform provider, the way to attach a key follows the platform that the provider block uses: the Claude API, Claude Platform on AWS, or Claude Models on Google Cloud (Anthropic managed). He should read the provider block to learn which procedure is his.

On every platform, he grants Anthropic access to the key before attaching it. His provider block uses the Claude API, so he then applies the `anthropic_external_key` resource on its own, validates the key, and sets `external_key_id` on the `anthropic_workspace`. An attached key can't be detached or replaced later.